Yuki is setting up a coding assistant for a mature codebase and wants to be asked questions and to approve a plan before any setup files appear in the repository.

Claude Code supports this through an interactive, multi-phase version of `/init`, the command that generates a starting CLAUDE.md instruction file. Yuki sets the environment variable `CLAUDE_CODE_NEW_INIT` to `1` before running `/init`, either in the `env` block of a settings file or in the shell:

```bash
export CLAUDE_CODE_NEW_INIT=1
```

With it set, `/init` asks which artifacts to set up: CLAUDE.md files, skills and hooks. It then explores the codebase with a subagent, fills gaps through follow-up questions, and presents a reviewable proposal before writing any files. The variable changes only how `/init` runs, so Yuki can leave it set.